**Auto memory and remembered go-aheads in Claude Code**

Auto memory in Claude Code was changed in version 2.1.345 (December 10, 2026) so that Claude could again act on a go-ahead that the user had asked it to remember. A go-ahead is a standing instruction to proceed, for example "always push after you commit". With the change, Claude no longer had to ask each time before following such an instruction.